`skver_...` IDs name Agent Skill versions throughout the current Claude Skills API, which is what you get with no beta header. They appear in URLs and in a Skill's `latest_version_id` field, for example `"skver_01AbCdEfGhIjKlMnOpQrStUv"`. They take the place of the epoch-microsecond strings used under `skills-2025-10-02`, such as `latest_version: "1759178010641129"`. IDs captured during the beta with the `skill_version_` prefix are still accepted as input. To resolve the newest version in a single call, use `GET /v1/skills/{skill_id}/versions/latest`.